Researchers who want their own experimental data next to published findings can get both in one place in Claude. Adding public literature is optional: the user decides whether to bring external sources in alongside the internal records held on the Benchling R&D platform. This option of mixing internal and external knowledge comes with the Benchling integration for Claude.